**Is the removal of a compliance marker logged, or only when one gets added?**

Removals are logged too. The Compliance API records an `org_taint_removed` activity when a compliance marker, called a taint, is removed from an organization. Its `taint` field names the marker that was taken off, for example the HIPAA marker; the field is an optional string that can be null. Additions have their own type, `org_taint_added`. To list just the removals:

```
GET /v1/compliance/activities?activity_types[]=org_taint_removed
```